**Q: I've written grant reports for years. How does Claude structure one, and can I trace its numbers?**

The `/grant-reporting` skill in the Claude for Nonprofits plugin for Claude Cowork drafts the report against your award letter. It reports your outcomes against each goal in the letter and your spending against each budget line. Claude takes each figure from your documents and cites the source, and it shows its work for any figure it calculated. You supply the funder's report form or template, the award letter or grant agreement, your outcomes for the reporting period, and your spending by budget line. Before submitting, make sure the draft's figures match your program and financial records.